**Availability in the Claude for Manufacturing OEE reference**

In the OEE reference of the `daily-production-report` skill, part of Anthropic's Claude for Manufacturing plugin, availability is one of the three OEE components and is computed as:

```
Availability = run time / planned production time
```

The denominator, planned production time, is described as a configured definition and not a derivation. It is set per site as scheduled shift hours minus whatever that plant excludes, such as planned maintenance windows, breaks or scheduled changeovers.